Tying your encryption key to the right owner at Anthropic takes a piece of information on the key itself. On Claude Platform on AWS, the key policy supplies it by naming your AWS account. Otherwise, a key for customer-managed encryption keys (CMEK) carries your Anthropic organization ID, set as a tag, a label, or a key policy condition according to your key management service. A key that several organizations share on Claude Platform or Claude Enterprise needs every one of their IDs.